Diego Chahuán, co-founder of the Chilean startup Vambe, said Claude's context retention "made a practical difference." In the Claude Platform case study he explained: "Claude could pick up a conversation from three days ago and remember what was discussed, what prices were quoted, what objections came up. This meant fewer lost deals." His remark concerns Vambe's conversational sales platform and names no version, though Sonnet 3.5 is the release that he recalls as a turning point.